Marco wrote a small script that copies his working notes to a network drive whenever he finishes a Claude Code session. The drive is slow, and the copy keeps getting cut short.

His script runs as a SessionEnd hook, and Claude Code gives those hooks a time budget that defaults to 1.5 seconds. The environment variable `CLAUDE_CODE_SESSIONEND_HOOKS_TIMEOUT_MS` overrides that budget, in milliseconds. Marco allows ten seconds in `~/.claude/settings.json`:

```json
{
  "env": {
    "CLAUDE_CODE_SESSIONEND_HOOKS_TIMEOUT_MS": "10000"
  }
}
```

The value applies in three situations: session exit, `/clear`, and switching sessions through interactive `/resume`. It also serves as the timeout for each SessionEnd hook that sets no `timeout` of its own, which covers Marco's script.